A cloud administrator runs Claude Code for his team through Vertex AI. Developers on an older build reported an error about an unsupported beta header. After an upgrade the error was gone, but one developer asked why tool search no longer seemed to be active.

The two observations have the same cause. Claude Code 2.1.119 (April 23, 2026) disabled tool search by default on Vertex AI, and it did so to avoid that unsupported beta header error. Tool search is the mechanism under which MCP server tools are deferred and are not always available up front.

Users who want the feature on Vertex AI opt in with `ENABLE_TOOL_SEARCH`. The administrator should tell the developer that opting in turns on the feature that was switched off because of the header error. This default change was specific to Vertex AI.